**One-line prompts backed by a packaged procedure**

A prompt as short as "Generate the daily status report from this activity log:" followed by the log text can be enough for a Claude API request. The log arrives as a plain string at request time. Everything about what makes a good report, including its sections, its tone, the way to summarize, and the treatment of blockers, was packaged beforehand. Those rules live in the `SKILL.md` file of the Skill attached to the request.